**Q: I set `CLAUDE_CONFIG_DIR` for a separate setup, and after updating, Claude Code seems to have forgotten my personal instructions from `~/.claude`. Did I break something?**

This matches a breaking change in Claude Code 2.1.347: when `CLAUDE_CONFIG_DIR` is set, the instructions in `~/.claude` stop loading. Keeping them takes two steps, both in the directory that `CLAUDE_CONFIG_DIR` points to.

1. Add this to that directory's `CLAUDE.md`:

```
@~/.claude/CLAUDE.md
```

2. Link that directory's `rules` to `~/.claude/rules`.

The first step covers your `CLAUDE.md` instructions, and the second covers the rules.